**Q: I've always just let suppliers quote however they like and then lined everything up in a spreadsheet myself. That gets me to the same place, doesn't it?**

A: Not according to the bid-comparability reference in Claude for Manufacturing's supplier-quote-request skill. Its example has three replies to one request. Supplier A quotes $4.10 per piece with tooling included. Supplier B quotes $3,180 per lot of 1,000 with tooling separate at $8,500. Supplier C quotes $3.85/pc at 1,000 and $3.40 at 5,000, tooling amortized over the first order, freight collect. The buyer spends an afternoon normalising these, guesses at whatever went unstated, and ends up comparing partly their own reconstruction. The reference argues that specifying the response format up front is what makes the later comparison honest.